A bicycle retailer buys Claude access from a retail-assistant vendor. Its merchandisers use it to write product descriptions, and the retailer also puts a Claude-powered chat window in front of its shoppers. The retailer passed the vendor's eligibility check, so the vendor's router sends both kinds of request down the same path.

That routing has to change. The retailer is an "end customer" eligible for zero data retention (ZDR), but an eligible end customer that serves Claude to its own customers can get ZDR only for internal use. On the models that the vendor's Platform Zero Data Retention terms cover, the merchandisers' requests may use the workspace with ZDR. The shopper chat requests belong in the workspace with 30-day retention, the same one that carries traffic for end customers who aren't eligible.